The summary never comes. A school's timetable assistant has already passed Claude the final room assignments in a progress update, so its code closes the job with an empty result, and Claude responds by waiting for more.

This is a detail of async tools on the Claude Messages API, where a slow call receives results with `status: "running"` until a final result ends it. The API accepts a `completed` result with no `content`, but Claude might then call `wait`, the tool it uses when it has nothing to do until a result arrives. When a running result already carried the last output, end the call with a final result that has short `content`:

```json
{
  "type": "tool_result",
  "tool_use_id": "toolu_01",
  "content": "Job 12 has finished."
}
```

A final result needs no `status`. Send nothing for that call afterward, and drop any output that arrives later.